**Permission mode and cleanup for Claude Code background agents**

Five minutes was the time after which the Claude Code daemon retired an empty, idle background session on its own, under version 2.1.141 of May 13, 2026. That cleanup covered sessions left behind by `←`. A second fix in the release stopped the permission mode from falling back to default: the mode in use carried over to background agents launched with `←←` or `/bg`.